A team lead likes the research chat running on his laptop and wants to open it to the whole office network that afternoon. With the Chat SDK × Claude Managed Agents quickstart (`managed-agents/chat-sdk` in the anthropics/claude-quickstarts repository), one change has to come first.

The function `getUser` in `src/bot.ts` is the app's auth boundary, and the demo version trusts every caller. That is why the default bind is loopback: the `HOST` setting defaults to `127.0.0.1`. He should replace `getUser` with his real session lookup before setting `HOST` to anything wider, such as `0.0.0.0`. If a deploy ships before that replacement is made, platform-level access protection should stay on for it. The quickstart's `skill.md` covers the topic under "getUser is the security boundary".